Finding a HubSpot contact's last activity date involves a naming trap. A field named `hs_last_activity_date` does not exist on the contact object, says the lead-triage skill's HubSpot reference in Anthropic's small-business plugin, so searching for it is pointless. The value shown under the label "Last Activity Date", which the skill needs for its recency penalty (a deduction for leads with recent activity), is stored in `notes_last_updated`.